**How many pull requests make code review scores comparable**

Comparing code review scores before and after a new rule only works when the scores are stable. In Claude Code, the number to aim for is 20 or more past pull requests that brought in a bug you later fixed, matched by as many healthy pull requests, meaning ones without a known bug. Have Claude expand the set to that size first, and test your `REVIEW.md` rule afterward. The command that builds this set and scores `/code-review` on it is `/eval-builder`, a public beta that needs Claude Code v2.1.346 or later.